**Our tunnel proxy config already has an `upstream` section for an older server. Now I need `upstream.tls.include_system_cas` for a new one. Replace the section, or start a second?**

Neither: extend the one that's there. In a Claude Enterprise MCP tunnel, all routes share a single set of proxy settings, so whatever the older server depends on has to survive your edit. Each dot in a setting's name marks a level of nesting, which means `upstream.tls.include_system_cas` is written like this, beside the existing keys:

```yaml
upstream:
  # existing keys stay here
  tls:
    include_system_cas: true
```

`upstream.allowed_ips` reads the same way, as an `allowed_ips` key beneath that same `upstream`.